The GraphQL `report` query is what the `tres-erp-rule-suggestions` skill, part of the TRES Finance plugin for Claude Code, uses to check on a presync export once it has been triggered. Claude runs it every 5 seconds, up to 60 attempts, matching on the export name and taking the newest result.

```graphql
query {
  report(name_Icontains: "<exportName>", limit: 1, ordering: "-createdAt") {
    results { id status progress link }
  }
}
```

Once `status` reads `DONE`, Claude uses `curl` to fetch the URL in `link` and saves the file as `data/<org_name>/presync.xlsx`.